# Questions and Answers: The Black Diamond Plugin for Claude

**What kind of data does the plugin cover?**
Black Diamond, a plugin in the Claude marketplace, provides client, portfolio, and performance data for advisors.

**How does a user get at that data?**
The plugin links Claude to Black Diamond. By the listing's account, answers drawn from the user's data come back in plain language, with no need to switch screens or run lookups by hand.

**What can be looked up or reviewed?**
Users can look up clients and accounts, track activity in private funds, and review fees and transactions. They can also pull performance and holdings.

**How detailed do holdings get?**
The listing says that performance and holdings can be pulled down to the tax lot, the level of an individual purchase within a position.

**Is the plugin limited to retrieving records?**
No. Its listing also describes finding opportunities for rebalancing (adjusting a portfolio's mix) and for tax loss harvesting (realizing losses for tax purposes). Launching rebalance sessions and running client reports on demand are included as well.

**Which tools does the plugin list?**
There are six. Two have search in their names, `blackdiamond_search_tools` and `blackdiamond_search_help_documentation`. Two have get in their names, `blackdiamond_get_user_context` and `blackdiamond_get_navigation_links`. The remaining pair are `blackdiamond_invoke_tool` and `blackdiamond_ask_data_warehouse`.